**I've used the Claude API directly for a while. Do I have to give up Anthropic's SDKs to use Amazon Bedrock?**

No. Anthropic's client SDKs support Bedrock, so you can keep using one. You also have a second route: call Bedrock with an AWS SDK directly. For Python that is `boto3`:

```bash
pip install "boto3>=1.28.59"
```

Expect small changes either way, because calling Claude through Bedrock differs slightly from calling the Claude API directly. You also need an AWS account with programmatic access configured before you start.

One caution applies to the Anthropic SDK route. Its latest version sends API version `2026-10-21` by default, and Claude models numbered 4.6 or lower don't support that on Bedrock, so pin an earlier SDK version for those models.